**A tide-table agent and a price-comparison agent**

A sailing-gear shop plans two agents. The first runs scripts against one marine-weather API. The second runs scripts that visit whatever competitor storefronts a staff member pastes in that day. The developer wants to know how open each sandbox should be.

Cloud environments in Claude Managed Agents (beta) offer two values for the `type` inside `networking`. `limited` restricts the sandbox to the hosts in `allowed_hosts` and is the mode to use unless the agent must reach sites that cannot be listed in advance. The tide-table agent has one known destination, so `limited` fits.

`unrestricted` grants full outbound access, with a general safety blocklist as the exception. The price-comparison agent has no fixed list of destinations, which is the case this mode exists for. Its risks should be reviewed before the shop uses it.